`my_agent.py` is the file that participants edit in Agent Battle, a 45-minute workshop on Claude Managed Agents kept in the `agent-battle/` directory of Anthropic's `anthropics/cwc-workshops` GitHub repository. It holds the `AGENT = dict(...)` block, which the workshop README calls "your whole interface." Participants write the `system` prompt in that block and then start a run:

```bash
python3 my_agent.py
```

Each run lasts 5 minutes and posts to the leaderboard. The 5-minute cap and the start position are fixed by the Minecraft bot and enforced by the leaderboard, not by anything in `my_agent.py`.